A two-person studio that makes language-learning games wants to do three things with Claude: test prompts in the browser, call the model from its game server, and get coding help in the terminal. Tomás, who handles the money, assumes that he needs three separate ways to pay.

One pool is enough. In the Claude Console, prepaid usage credits that an organization purchases cover API access, playground usage and Claude Code. The studio's prompt tests in the playground, its server's Claude API calls and its Claude Code sessions through the Console account all draw on the same purchased credits. Timing matters, though: the credits have to be bought before the Claude API is used. As the studio works, the credits are applied to its usage according to Anthropic's current pricing.